A partnerships manager is asked to cover a partner meeting tomorrow morning for a colleague who is out sick. She doesn't know who will attend, and she wants something to read tonight so that she arrives informed.

The Endgame plugin for Claude has a skill for this stage of the work, `meeting-prep`. According to the plugin's listing in the Claude marketplace, it prepares a GTM (go-to-market) user for a customer, prospect, partner, renewal, implementation or internal account meeting. Partner meetings are on that list, so her case is covered.

The skill is meant for requests such as prepping for a meeting, getting a pre-read or identifying attendees. She adds the Endgame plugin, which draws on a user's Endgame customer and prospect context, and asks Claude to identify the attendees of tomorrow's meeting and give her a pre-read.